A platform administrator is building an internal form where teams register the tools that their Claude agents use. One free-text box asks who may call the tool, and people fill it with entries such as "python" or "code_execution". He wants to replace the box with a fixed list of choices.

In the Claude beta Messages API, the matching field on a custom tool is `allowed_callers`, an optional array. It accepts four values: `"direct"`, `"code_execution_20250825"`, `"code_execution_20260120"` and `"code_execution_20260521"`. A bare `"code_execution"` with no date suffix is not among them.

```json
{
  "name": "lookup_order",
  "input_schema": {"type": "object"},
  "allowed_callers": ["direct", "code_execution_20260521"]
}
```

Because the field is an array, his form uses checkboxes so that a team can pick several values. Because it is optional, the form omits the field when nothing is checked.